**What does `async_tools` actually do on a Managed Agents session, and is it on unless I disable it?**

It's off when omitted. Setting `async_tools: {type: "enabled"}` lets the agent keep working and read messages while its tool calls run. For new Claude Managed Agents sessions, enabling it is recommended.

```ts
const session = await client.beta.sessions.create({
  agent: agent.id,
  environment_id: environmentId,
  async_tools: { type: "enabled" },
});
```

Two cautions apply to this TypeScript call. The setting is create-only, so you can't switch it on for a session that already exists. It also changes how your client answers tool calls, so read up on async tools and review your tool-answering code before you enable it.